**On-call runbook: a Claude API request is rejected after `cache_control` was added at the top level**

Prompt caching on the Claude API stores a prompt prefix up to a *breakpoint*. Breakpoints are set in two ways: an explicit `cache_control` marker on a content block, or automatic caching, which is a single `cache_control` field at the top level of the request. Mixing them in one request is supported, and the mix produces a 400 error in two documented cases. Check those first, then check availability.

**Check 1: count the explicit markers.** A request has 4 breakpoint slots, and the automatic breakpoint needs one for itself. With 4 explicit markers already present there is no free slot, and the API answers with a 400. Remove one marker, or remove the top-level field.

**Check 2: inspect the last block.** If that block has its own marker, compare its TTL (cache lifetime) with the TTL of the top-level field. This fragment fails, because the block asks for 1 hour while the top-level field keeps its 5-minute default:

```json
"cache_control": {"type": "ephemeral"}
```

```json
{"type": "text", "text": "<last block of the prompt>", "cache_control": {"type": "ephemeral", "ttl": "1h"}}
```

Aligning the two TTLs ends the error. Automatic caching then does nothing, because an explicit marker on the last block with the same TTL turns it into a no-op. Deleting the marker from the last block also ends the conflict, and it leaves the automatic breakpoint in charge of the tail.

**Check 3: confirm the model and platform.** Automatic caching is not offered everywhere. A model or platform that lacks it rejects the top-level field itself, whatever the markers look like. On such a target, drop the field and cache with explicit markers only.